Having verified her answer, Ingrid, a product lawyer, still has to message the requester and update the ticket. She often does the first and forgets the second.

Connectors in Claude Cowork link Claude to those tools. With a messaging connector (Gmail, Slack), Claude drafts the reply in the tool she would send it from. With a task-tracker connector (Jira, Linear, Asana), it posts her decision, links the source, and marks the ticket done. One prompt covers both:

```
Draft a reply to [the product manager] in [your messaging tool] — my view: [your call on the question]. Then close the ticket in [your task tracker]: post my decision and the brief's list of what the question reopens, link the source review, and mark it done.
```

In Manual mode, Claude asks before it sends or changes anything, unless the tool is set to Always allow.